**Q: Research agent, Claude Opus 5.6. My "deadline moved up" notice after tool output sometimes has zero effect. Why?**

When a mid-conversation `role: "system"` message follows tool results in the Claude API's `messages[]`, Claude Opus 5.6 might ignore it unless the message says where it came from. Start your application's own text with a line that names the origin, then give the notice:

```json
{"role": "system", "content": "This app received the following while you were working. The deadline moved up; finish with a short summary."}
```

The opening sentence, "This app received the following while you were working.", is what identifies the origin. The usual rules still hold: content is text-only, the message ends the array or precedes an `assistant` turn, and the platform must support the feature.